The first three minutes of every run of a carpooling app's maintenance agent go to installing a compiler, a database client and a handful of shell tools on a rented virtual machine. Its developer is tired of debugging that bootstrap step.

Claude Managed Agents (beta) removes it when the agent uses a `cloud` environment. Its sandbox is an isolated Linux container on Anthropic-managed infrastructure, and programming languages, databases and utilities are already installed in it. The agent can call `python3`, `node`, `psql` or `git` at once, with no installation step.

The developer should note where that convenience ends. A self-hosted sandbox runs on your own infrastructure and contains whatever your worker provides. If the team later moves the agent there, the pre-installed set does not come along, and supplying the tools falls to the worker.